Two data categories in the Claude Enterprise Analytics API help a Claude Enterprise organization follow adoption. Activity summaries report daily, weekly, and monthly active users at the organization level, along with seat counts and pending invites. Project, skill, and connector usage gives adoption breakdowns for four things: classic projects, the new projects experience, skills, and connectors.